**Per-person usage reports from the gateway**

A marketing agency wants its model gateway to show how much each copywriter uses the campaign drafting agent. The agent runs on a self-hosted Claude Managed Agents server, and the agency already uses Microsoft Entra ID, so the developer plans to set `inference.credentials.supplier` to `azure`.

That supplier cannot deliver the report. Its token names the server's own Azure identity and no person, so the gateway cannot tell from it who is calling. A gateway that must know which person is calling needs the `oauth_exchange` supplier. There, the server asks a callback that you build for a signed assertion, tells it which caller created the session, and exchanges the assertion for an access token.

Where the server's identity is enough, `azure` is suitable. Before you rely on it, run a turn through your gateway under the identity that your servers will use.